**How long does Anthropic keep the files that Claude creates with the bash and text editor tools?**

*I assumed they live in some container on Anthropic's side and expire eventually.*

Those files are wherever your code wrote them, because both tools are client-executed in the Claude API. Claude returns a `tool_use` block that describes a shell command or file edit. Your code performs the action locally and reports the outcome in a `tool_result`. The API is stateless, so your application is what maintains the shell session or the filesystem between turns.

Anthropic hosts no sandbox for client-side tools. If you want commands to run in a container or a virtual machine, you host it. Bash commands are untrusted model output and need an isolated environment: a container, a VM or a restricted user.